**Code review: request settings for a Claude Opus 5.6 coding agent**

A pull request moves an agentic coding service on the Claude API from Claude Opus 5.5 to Claude Opus 5.6. Its system prompt already asks for progress updates, and its interface renders only `text` blocks. The submitted request fragment reads:

```json
{
  "max_tokens": 16000,
  "output_config": {"effort": "low"},
  "thinking": {"type": "adaptive"}
}
```

**Comment on `max_tokens`.** Raise this to 128,000 and stream the response. Thinking uses up this limit even when none of it comes back to us, so 16,000 can cut a long turn short.

**Comment on effort.** The `low` value was copied from the Opus 5.5 configuration without testing. An effort level, which governs how much the model thinks, doesn't produce the same amount of thinking on Claude Opus 5.6 as on Opus 5.5. Start from the default, `medium`, then test several levels including `low`, comparing quality, tokens, and cost per task.

**Comment on progress display.** On Claude Opus 5.6, updates longer than a sentence or two arrive in progress-update `thinking` blocks, which are empty unless we ask otherwise. Add `"display": "updates"` and send the `thinking-display-updates-2026-08-18` beta. The blocks will then hold update summaries without exposing the reasoning. The interface should also render each `thinking` block that contains text, next to the `text` blocks that carry the plan and most short updates.

The revised fragment, sent with that beta and with streaming:

```json
{
  "max_tokens": 128000,
  "output_config": {"effort": "medium"},
  "thinking": {"type": "adaptive", "display": "updates"}
}
```